**Welcome note for a developer joining a Claude Managed Agents project**

Most of your first week will be spent on the code that sends events into sessions of Claude Managed Agents, a beta product reached with the header `anthropic-beta: managed-agents-2026-04-01`. Start with the SendEvents body, which is a JSON object holding an `events` array. The smallest useful one carries a single user turn:

```json
{"events": [{"type": "user.message", "content": [{"type": "text", "text": "Hello"}]}]}
```

Change `type` to `"system.message"` and the same wrapper delivers system-level context instead. Only the `type` value separates the two kinds. Be deliberate with system messages, because their text is appended for the turn in progress and stays in force for the turns after it.

Model support is the other catch. The API looks at the agent's primary model, and only that model, when it decides whether `system.message` is allowed. The event works on Claude Opus 4.8 and later, Claude Sonnet 5.5 and later, and Claude Haiku 5.5. It also works on versions 5, 5.1 and 5.2 of both Claude Fable and Claude Mythos. Claude Sonnet 5 does not support it.

You will also meet custom tools, whose results our own code supplies. When the agent calls one, we reply with this event:

```json
{
  "type": "user.custom_tool_result",
  "custom_tool_use_id": "sevt_abc123",
  "content": [{ "type": "text", "text": "Result data" }],
  "is_error": false
}
```

The value in `custom_tool_use_id` is the ID of the tool use that we are answering, so carry it through from the call to the reply.